**Keeping Bash commands whole for command-line matching on Windows**

Rosa administers Windows laptops for a small design agency whose developers use Claude Code on Max plans. A monitoring tool she runs matches on process command lines, and its patterns expect each Bash command to appear as a single argument.

Claude Code 2.1.335 (December 3, 2026) added a Windows managed setting, meaning one an administrator sets, named `disableWindowsBashCommandSplit`. On Pro and Max plans, the value `true` keeps Bash commands in one argument for tools that match command lines:

```json
{
  "disableWindowsBashCommandSplit": true
}
```

The setting applies to v2.1.319 or later, so Rosa checks each laptop with `claude --version`. There is a cost to weigh before rolling it out: with the value `true`, long commands may fail. She tells the developers, so that a failing long command doesn't surprise them.